SEP-2322 (Multi Round-Trip Requests), a Model Context Protocol (MCP) proposal created 2026-02-03 and now Final, set out to make server-initiated requests within a client-initiated request cheaper to support, for example an elicitation during a tool call. Its target is the common case of ephemeral tools, which hold no server-side state, in horizontally scaled, load-balanced deployments. The solution had to work without an SSE stream, a persistent storage layer or stateful load balancing. Servers must therefore be able to process each request using only the information that request contains.